**Translating `ccr_agent_proxy_profile_updated` for our changelog. What are the possible `updated_fields` names in plain words?**

A "proxy profile" in these Activity Feed event names is a Claude Tag Bundle, and each of the three names points to one part of it:

| Name | Part that changed |
| --- | --- |
| `plugin_ids` | Plugins |
| `system_prompt_addendum` | Instructions |
| `github_installation_permissions` | Repositories |

Details live elsewhere in the event. Repository changes are in `github_access_changes`, and plugin changes are in `plugin_ids_added` and `plugin_ids_removed`, which can be incomplete. The instruction text isn't included at all. `profile_id` holds the Bundle's `id`. The Claude Tag API that can make these edits is in beta, for Claude Enterprise organizations only.